**How to bring ad, revenue and customer data into Anthropic's Small Business plugin**

These steps follow the connector map of Anthropic's Small Business plugin, in which a connector is a link to an outside tool.

1. **Identify the ad platform.** The `ad-manager` skill connects natively to TikTok Ads, and Canva is optional. Any other ad platform is reached through a Zapier connection made with the `build-connector` skill. CSV performance exports also work, and the map describes them as "the common path today."

2. **Use the build skills for gaps.** `build-connector` needs no connector, and Emergent and Zapier are optional for it. Its three companions under "Build & meta" need none either. `build-agent` may use whatever it builds against, and `smb-onboard` can interview the owner and recommend what to connect. `brand-style` reads a website via WebFetch or takes a plain-words brand description, and uses the house default when skipped.

3. **Add a revenue source.** The connected path of `growth-pulse` needs HubSpot plus one revenue source. Its optional list is Mailchimp, PayPal, Shopify, Square, Stripe and TikTok Ads, and CSV exports are its fallback. `content-strategy` needs QuickBooks or PayPal, can add Shopify and Square, and otherwise reads a sales CSV.

4. **Check each command's gate,** meaning what it needs in order to start. `/marketing-monday` begins with any one of PayPal, Shopify or HubSpot, and TikTok Ads adds the paid-spend layer. `/grow-pipeline` needs HubSpot together with Apollo or Clay. `/reactivate` begins with a CRM, a payments connector (PayPal, Square, or Stripe) or a storefront (Shopify or Square), and a ledger and a support desk add invoice and service history.